**The SSH host field in Claude Desktop**

**SSH host** is the field in Claude Desktop's Add SSH connection dialog that identifies the remote machine where Claude Code will run. It accepts a name from `~/.ssh/config`, a `user@hostname` address, or an `ssh` command that sets only a port, a user, or a key file. One example of each form:

```
devbox
dev@build.example.com
ssh -p 2222 -i ~/.ssh/id_ed25519 dev@build.example.com
```

Any other `ssh` option, such as `-J`, belongs in a `Host` entry in `~/.ssh/config`.